**Q: Is it true that reviewers on the Anthropic SDK for Go flag code comments for being too long? I tend to write a paragraph above my helper functions.**

Yes, for symbols that aren't public. The `REVIEW.md` file in anthropics/anthropic-sdk-go says to report as Important a comment that runs past three lines on a symbol that is not public, so a paragraph above a non-public helper would be reported once it passes three lines. The length limit is stated only for non-public symbols. The same rule also covers content: a comment that restates the code is reported as Important.